Whichever form of a work is preferred for making modifications is what the GNU General Public License version 3 calls "source code"; every form other than that is "object code". The license also names a class of interfaces that qualify in one of two ways. They may be official standards set by a recognized standards body, or, when specified for a particular programming language, they may be in wide use among that language's developers. Such an interface is a "Standard Interface".